Suppose a runner claims a Claude Code cloud session and the developer's first message gets no answer from Claude. In a self-hosted environment (Team and Enterprise plans, public beta, off by default), one possible cause is how a proxy on your network handles long-lived responses. Response buffering is not allowed on that path, because sessions stream using server-sent events over HTTPS.